**Telling why the Claude API blocked a browser request**

To learn what kind of setting stopped a direct browser call to the Claude API, read how the 401 message finishes after `CORS requests are not allowed for this Organization`. When a data retention arrangement is responsible, zero data retention (ZDR) being one example, the text goes on with `because of custom retention settings`. Any other blocking setting on the organization or workspace produces the ending `because of its settings`.